**I filtered compliance activities on `workspace_member_spend_limit_updated` to track our workspace's API budget, but that seems wrong. Which types should I use?**

That type tracks per-member Claude Code limits, so it won't show workspace API budget changes. In the Claude Compliance API's `GET /v1/compliance/activities` feed, a workspace-level API spend limit has its own types:

- `workspace_spend_limit_created` means such a limit was created.
- `workspace_spend_limit_updated` means its amount was changed.
- `workspace_spend_limit_deleted` means it was deleted.

A fourth type, `workspace_spend_limit_alert_emails_updated`, is recorded when the email recipients for a workspace's spend limit alerts are updated. List whichever of these you want in the `activity_types[]` query parameter.